**"Continue with email" after SSO is enabled in Claude**

"Continue with email" is the login option that still works for certain users after a Claude organization enables single sign-on (SSO). These are people who have an existing Free, Pro, Team, Max or Ultra account on the company's verified domain and who were not added to the SSO application. They can use it to reach their existing accounts on one condition: the setting "Require SSO for Claude" must not be enabled. Once that setting is on, those accounts become inaccessible to them.